# Triage queue: four axt-verify tickets and how each was routed

These sample tickets concern `axt-verify`, Anthropic's verifier for the Access Transparency transparency log (beta), an append-only signed record read through the Compliance API. A checkpoint is the signed statement that commits to the log's entries, and an inclusion proof shows that one event sits under it.

**Ticket 1: "Enabled yesterday, job exits `3`, every call returns `404`."**
Closed as expected. The log is created by the first Access Transparency event Anthropic records for the organization, and all transparency log endpoints answer `404` before then. Note for later: after one run has succeeded, a lasting exit status `3` does need escalation.

**Ticket 2: "Our script got `404` on a proof for an event the Activity Feed had just returned."**
Closed with advice to retry after a short delay. The event arrived moments ahead of the checkpoint that covers its position. Reopen and escalate if the proof is still missing a day later.

**Ticket 3: "Exit `2` at startup, API said `403`."**
Sent to the job's owner. A key rejected with `401` or `403` before any checkpoint has verified is a configuration error. The same status covers a missing or malformed flag, an absent `ANTHROPIC_COMPLIANCE_ACCESS_KEY`, and a state file that is unreadable or tied to a different origin.

**Ticket 4: "Exit `1`, API said `403` on an inclusion proof."**
Escalated as a security finding. The HTTP code matches ticket 3, but here the refusal concerns a proof for an event the feed already served. A `400`, `401`, or `403` at that point is a verification failure, as is a proof that comes back for some other `leaf_index` than the one asked for. The state file and output were kept and reported to the Anthropic account representative.